Anthropic's article "Building effective human-agent teams" describes how roles get assigned. When a project kicks off, humans chat with the agents to work out which roles to assign and how they will work together. Once the jobs are clear, an agent might spin up other agents so that specific tasks go to agents with the right memory and appropriate access. Agents need all the tools their job requires: one handling data analysis might need BigQuery, and one performing QA might need the Playwright MCP.